**Q: I'm in sales and not much of a prompt writer. How do I get an agent's email drafts to sound like me?**

Shahboz Ibragimov, a business development representative on Anthropic's Japan team, advised on October 16, 2026 that a detailed prompt isn't needed every time: "Describe the job once, let Claude draft, fix the draft, and let it keep the fix." He also held that the knowledge base matters more than the prompt. In his fleet on Claude Managed Agents (beta), every correction and past interaction is saved where all the agents can read and write it, so Claude takes its context from there instead of from a longer prompt. Getting the drafts to sound like him took a few hundred cheap rounds of drafting, fixing and saving.